MotherDuck's integration in the Claude marketplace, which connects AI assistants to a MotherDuck data warehouse, is described in its listing as working with real-world data. The listing names two things that the integration does not require in order to do so: semantic models and pre-configuration.